An IT administrator at a mid-sized insurer has rolled out the Claude Office add-in, and a colleague on a MacBook reports that the side panel in Excel misbehaves. She wants to see its JavaScript errors, but the panel has no address bar and no F12 key that does anything.

The debug command of Anthropic's claude-for-msft-365-install plugin says that on macOS the tool for this is Safari Web Inspector, and that three "gates", settings that each have to be switched on, stand in the way:

1. Office developer extras, set with `defaults write` for each Office app.
2. Safari's Develop menu, enabled in Safari's Advanced settings.
3. The macOS Developer Tools allowlist in System Settings, on Sonoma and later.

The command warns, "Gate 3 is the one everyone misses." If she skips the allowlist, Safari reports "No Inspectable Applications" even with the first two gates open.